**New to this API. I set `limit` when listing my workspace's rate limits and got only part of the list. How do I get the rest?**

Follow the cursor. When `limit` cuts the result short, the response from the Claude API's beta List Workspace Rate Limits endpoint includes a `next_page` string. Send that string back as the `page` query parameter on your next request:

```bash
curl "https://api.anthropic.com/v1/organizations/workspaces/$WORKSPACE_ID/rate_limits?limit=10&page=$NEXT_PAGE" \
    -H 'anthropic-version: 2026-10-21' \
    -H "Authorization: Bearer $ANTHROPIC_API_KEY"
```

Here `$NEXT_PAGE` holds the previous response's `next_page` value. The cursor is opaque, so `page` is not a page number that you count up yourself. Repeat until `next_page` is `null`, which means no entries remain.